`client.Organization.RBACRoles.Permissions.List` in the Anthropic Go SDK lists the permissions of one RBAC (role-based access control) role in an organization. After the context, its arguments are the role's ID as a string and a query struct of type `anthropic.OrganizationRBACRolePermissionListParams`. The method calls GET /v1/organizations/rbac_roles/{rbac_role_id}/permissions, and its result is a `*pagination.PageCursor[anthropic.RBACRolePermission]` together with an error.

```go
client.Organization.RBACRoles.Permissions.List(ctx context.Context, rbacRoleID string, query anthropic.OrganizationRBACRolePermissionListParams) (*pagination.PageCursor[anthropic.RBACRolePermission], error)
```